**Five mistaken assumptions about risk detection in self-hosted Claude Managed Agents**

Risk detection has Claude review the sessions of agents on a self-hosted Claude Managed Agents server and report risky behavior. These assumptions about it are wrong.

*"Self-hosted means the session content stays on my server."* A check sends the content of every session it reviews to your inference provider. If a credential shows up in a tool result, that credential is part of what is sent.

*"The reviews cost nothing extra."* Each review is a call to Claude Haiku 5.5 made through your inference provider, and your organization is billed for the checks.

*"No findings means no risky behavior."* The reviewing model, Claude Haiku 5.5, can overlook something risky. Checks also skip very large sessions, so an empty result says nothing about those. The error runs in the other direction too: a session can be flagged by mistake, which is a reason to read the evidence in a finding before acting on it.

*"Deleting a session removes its review."* Reviews are kept in your database, and they remain there once the session itself has been deleted. A team that expects a session deletion to clear everything related to that session will still find the review.

*"Any self-hosted server can use it."* Some servers can't run risk detection. Confirm availability for the specific server before building a process that depends on daily checks.